**What decides which tools a Claude Code subagent has**

To limit a subagent to a few tools of the organization's MCP server, when that server stands in for the subagent's own, name those tools in the subagent's `tools` list. Claude Code began enforcing that limit in version 2.1.359 on January 5, 2027. For task-tracking tools, the deciding factor since that version is the model the subagent itself runs on, and the session's model no longer determines it.